**Design note: an overnight long-report pipeline on Claude**

*Requirement.* The pipeline reads archives of about 400,000 words and drafts reports that may exceed 128K tokens. Results are not needed immediately.

*Input sizing.* With the current tokenizer, which Claude Opus 4.7 introduced, 1M tokens holds roughly 555k words (about 2.5M Unicode characters). The older estimate of 750k words describes models before that tokenizer. A 400,000-word archive fits within the 555k estimate.

*Output sizing.* The synchronous Messages API caps output at 128K tokens for the candidates below. The Message Batches API allows up to 300k with the beta header `output-300k-2026-03-24`. Supported models are Claude Opus 5.5, Claude Opus 5, Claude Opus 4.8, Claude Opus 4.7, Claude Opus 4.6, Claude Sonnet 5.5, Claude Sonnet 5, Claude Sonnet 4.6 and Claude Haiku 5.5.

*Candidates, each with a 1M context window.* Prices are input / output per million tokens, and effort defaults apply to the Claude API.

- Claude Haiku 5.5 is on the 300k list. It is priced from $0.10 / $0.50, with adaptive thinking, `medium` default effort and a June 2026 knowledge cutoff.
- Claude Opus 4.8, a legacy model, is also listed. Its knowledge cutoff is January 2026.
- Claude Sonnet 5.6 ($2 / $10, `medium` effort, October 2026 cutoff) and Claude Fable 5.2 ($8 / $40, `high` effort, June 2026 cutoff) both have always-on adaptive thinking, but neither appears on that list.

*Thinking control.* On Claude Opus 4.8, adaptive thinking lets the model determine how much to think, guided by the effort parameter, whose default is `high`. Manual `budget_tokens` control, called extended thinking, belongs to earlier models.

*Decision.* Trial Claude Haiku 5.5 and Claude Opus 4.8 in batches with the header set.